Priya, a backend developer, wants one agent to hand parts of a job to two helper agents, and she expects to need a special kind of object for the helpers. The research-desk workshop in Anthropic's cwc-workshops GitHub repository shows otherwise. Its point is that a "sub-agent" in Claude Managed Agents is just another agent, listed on its coordinator.

She meets this in Act 2, "Staff the desk". The stub TODO(workshop-3) in `src/lib/provision.ts` defines the filing analyst agent. Priya gives the analyst a multiagent coordinator roster that holds the two specialists (a financials extractor and a risk analyst) plus `{ type: "self" }`. She also attaches the edgartools skill, the desk's manual for pulling SEC data. The specialists are agents in their own right, and the roster is what puts them under the analyst.